A per-meeting history of Zoom events is kept by the Zoom plugin's meeting dashboard example in `anthropics/knowledge-work-plugins`. Every verified event becomes an object with three keys: `type` for the event name, `timestamp` for an ISO string from `new Date().toISOString()`, and `data` for the payload. Logging happens first, the state update follows, and Zoom then receives an HTTP 200 reply. The history is the meeting's `events` array, filled by the webhook handler at `POST /webhooks/zoom`.

```javascript
// Log event
meeting.events.push({
  type: event,
  timestamp: new Date().toISOString(),
  data: payload
});
```